A freelance marketing consultant already does much of his brainstorming in Claude.ai. One afternoon he comes up with a small web app for a client's event and asks himself whether the idea can be carried all the way to something live, without breaking his flow between thinking it up and building it.

Lovable, an app building platform listed in the Claude Marketplace, addresses this, because it is now natively connected to Claude.ai. Its listing says the connection lets users go from an idea to a deployed app, "ideating, building, and shipping in one motion." Deployed here means the app is released and running, not left as a plan or a draft. For the consultant, the listing's claim is that working out the concept, constructing the app and shipping it happen as one continuous sequence through Lovable's native link with Claude.ai.